**Effort: intelligence on one side, tokens on the other**

The effort parameter of the Claude API tunes how much intelligence Claude Sonnet 5 applies relative to the tokens it spends. Moving down the levels gives up capability in return for faster speed and lower costs. `high`, the default, balances token usage and intelligence for most use cases. `xhigh`, or extra high, is the recommended setting for the hardest coding and agentic tasks. Experimenting with other levels allows further tuning.